The `/auth` route is step 1 of the User Authorization OAuth example in the OAuth flows guide of the partner-built Zoom plugin, part of Anthropic's knowledge-work-plugins repository. This Express route builds a URL for Zoom's authorization endpoint, sets four query parameters (`response_type`, `client_id`, `redirect_uri` and `state`), and redirects the user's browser there. The `state` variable holds a random value generated earlier in the route.

```javascript
const authURL = new URL('https://zoom.us/oauth/authorize');
authURL.searchParams.set('response_type', 'code');
authURL.searchParams.set('client_id', process.env.ZOOM_CLIENT_ID);
authURL.searchParams.set('redirect_uri', process.env.ZOOM_REDIRECT_URL);
authURL.searchParams.set('state', state);

res.redirect(authURL.toString());
```